Watching Claude Code trace a bug in a large TypeScript service, Gabriel notices it opening file after file just to locate where one interface is declared. He has started looking up the paths himself and pasting them into his prompts to spare it the hunt.

A code intelligence plugin removes the need for that workaround. With one in place, Claude Code can go directly to a definition and skip reading through many files in search of it. The recommendation applies to projects written in a typed language, which Gabriel's is.

Claude starts a task by reading code, so it would generally find the declaration eventually. What the plugin changes is the route: one jump to the definition in place of a search across the codebase.